Some repetitive tasks in a small company suit automation with AI, while others are better kept in human hands, and telling them apart is a learnable skill. So is designing an AI-augmented workflow that can be repeated, built from Product, Process, and Performance Descriptions with a plan for the 4D Framework's Diligence competency at each stage. Both skills are taught in the Claude Academy course "AI Fluency for small businesses."